Sofia, an analytics engineer at a sporting goods company, has added her team's marketing measurement connection to Claude. A colleague mentions there is also something for the coding tool she uses all day. She wonders whether she received it already, and whether the connection is incomplete without it.

Lifesight, the marketing measurement platform, offers a Claude Code plugin, and it is optional. It is also distributed separately from the Lifesight connector listed in the Claude marketplace. Adding the connector and getting the plugin are two different steps.

Sofia does not need the plugin to use the Lifesight connector, whose stated requirements are an existing Lifesight account and access to a populated workspace. If she wants the Claude Code plugin too, she has to obtain it separately.